**Which header carries the gateway token from the Claude Office add-in**

By default, each request that Claude for Microsoft 365 sends to an organization's LLM gateway carries the user's gateway token in the `x-api-key` header. The add-in can send the token as a bearer credential instead:

```
Authorization: Bearer <token>
```

Switching to this form is an admin decision made in the add-in's manifest, where the admin sets `gateway_auth_header: authorization`. The bearer header then replaces `x-api-key` for the token.